Teams that want to complete advanced revenue tasks in Claude without switching tools are the audience for one plugin in the claude.com marketplace. Its page says it also lets teams move faster and combine insights across systems, and that it does so by bringing a revenue platform's knowledge and actions into Claude. That platform is Outreach, and the marketplace lists the plugin under the same name, Outreach.